Before handing a project to another team, Priya, an engineering manager at a game studio, wants to see how much authority a build automation identity holds. Knowing that it belongs to a workspace is only half the picture. She also needs its role in each one.

One request to the Claude API covers both. The List Workspaces For Service Account endpoint, `GET /v1/organizations/service_accounts/{service_account_id}/workspaces`, returns an entry per workspace membership, and each entry includes `workspace_role`, the role the service account has in that particular workspace. An entry can contain, among its other fields:

```json
{
  "workspace_id": "workspace_id",
  "workspace_role": "workspace_admin"
}
```

Priya reads `workspace_id` and `workspace_role` together to pair each workspace with the role held there. Her request needs an OAuth access token with the `org:admin` scope, not an Admin API key.